The document request template in the `client-letter` skill, from the legal-clinic plugin in Anthropic's anthropics/claude-for-legal repository, lists the documents the clinic needs from a client, for example "Your lease agreement". It says how to deliver them: drop off at the clinic, email, or bring to the next appointment. It gives a send-by date and, if there is a deadline, explains the reason. It also invites the client to call the clinic if some documents are missing or the request is unclear.